A developer is building a data-analysis chat product, classified as a promptable offering, and is adding enterprise safeguards for its business customers. His first design creates a separate identity for every department at every customer, and the count is already in the hundreds.

Enterprise Frontier Safeguards (EFS) asks for fewer. With a promptable offering, the unit is the end customer, meaning one of the company's own customers. Use a single user profile for each end customer. The exception is an end customer that serves Claude to its own customers, which takes two user profiles.

Suppose a retailer uses the product only for its own staff, while a consultancy also serves Claude onward to its clients. The retailer gets one user profile, however many departments it has, and the consultancy gets two. The product then sends the relevant user profile's ID on each request.